**Moving a Claude Sonnet 5.5 workload from the Claude API to AWS. Which ID goes in the config?**

That depends on which AWS route you take, because there are three:

- Amazon Bedrock: `anthropic.claude-sonnet-5-5`
- Amazon Bedrock (bedrock-runtime): `global.anthropic.claude-sonnet-5-5`
- Claude Platform on AWS: `claude-sonnet-5-5`

Only the two Bedrock entries carry a prefix. On Claude Platform on AWS you keep the plain string that you already send to the Claude API. Should the workload later land on another cloud, the plain `claude-sonnet-5-5` is also the ID on Microsoft Foundry and on Claude Models on Google Cloud, in both the Google managed and the Anthropic managed variants.